Every Monday, a sheet-music library sends its subscribers back through the browser login, only to confirm that their Claude account access still stands. Musicians find it tiresome, and the developer wants a background check instead.

Signing in with Claude, currently in beta, offers the `offline_access` scope, which gives the app a refresh token representing the other scopes it requested. Refreshing gets the app a current ID token, which it can use to check that access hasn't ended.

One setup step comes first. An app created for sign-in starts with `openid`, `email`, and `profile` turned on, but **Offline access** has to be turned on from the app's **Permissions** tab before the app requests the scope. The library's `scope` can then be `openid email offline_access`. Each refresh replaces the refresh token, and the old one stops working with no grace period.